Aisha's release script passes four `--plugin-dir` values to Claude Code, some directories and some archives. One of them stopped loading, and she has been removing them one at a time and rerunning to find the culprit.

With Claude Code v2.1.283 or later, a single run tells her. In the `stream-json` output of a non-interactive `claude -p` run, the `system/init` event has a `plugin_errors` array of plugin load-time errors, each with `plugin`, `type`, and `message`. When a `--plugin-dir` directory or archive itself fails to load, for example because the path is missing or the archive is invalid, its entry also includes `path`, the resolved absolute path.

Aisha compares that `path` with her four values to see which one failed. The field requires v2.1.283 or later, so she should check her installed version if it is absent.